**Forum answer: signing an MCP tunnel server certificate on OpenSSL 1.1.1**

*Question.* My host has OpenSSL 1.1.1. I am doing the manual Docker Compose install of MCP tunnels on Claude Platform (research preview), and I planned to sign the server certificate with `-copy_extensions`. Will that work?

*Answer.* It will not, because `-copy_extensions` exists only in OpenSSL 3.0 and later. Put the extensions in a file and hand it to `openssl x509 -req` with `-extfile`, which also works on OpenSSL 1.1.x:

```bash
cat > data/tls.ext <<EOF
subjectAltName = DNS:${TUNNEL_DOMAIN},DNS:*.${TUNNEL_DOMAIN}
authorityKeyIdentifier = keyid,issuer
extendedKeyUsage = serverAuth
EOF

openssl x509 -req -in /tmp/server.csr \
  -CA data/ca.crt -CAkey data/ca.key -CAcreateserial \
  -out data/tls.crt -days 90 \
  -extfile data/tls.ext
```

The file gives the certificate a Subject Alternative Name covering the tunnel domain and its wildcard, an authority key identifier, and `serverAuth` as the extended key usage.

Check how you built the certificate authority (CA) as well. Its extensions go on the `openssl req -x509` command line, so whatever your distro's `openssl.cnf` sets by default does not decide the outcome:

```bash
-addext "basicConstraints=critical,CA:TRUE" \
-addext "keyUsage=critical,keyCertSign,cRLSign" \
-addext "subjectKeyIdentifier=hash"
```

One more step is easy to forget after signing. Your host user owns the private key `data/tls.key`, but the `mcp-proxy` container that reads it from a bind mount runs as non-root UID 65532. That container needs the world-read bit to open the file, so finish with:

```bash
chmod 644 data/tls.key
```